# Decision guide: diagnosing a faulty virtual camera in the Zoom Video SDK for Windows

Three common issues are listed in the Send Raw Video example of the partner-built Zoom plugin (anthropics/knowledge-work-plugins), which injects custom frames through a class implementing `IZoomVideoSDKVideoSource`. The symptom determines which one to check.

**Is there no picture at all?** The cause given is a missing `startVideo()` call after the video source was set. Registration alone is not enough, because `startVideo()` is required and triggers the `onStartSend` callback. In this fix, `videoHelper` is the `IZoomVideoSDKVideoHelper` and `source` is the custom video source:

```cpp
videoHelper->setExternalVideoSource(source);
videoHelper->startVideo();  // Required!
```

**Does video appear, but at too low a frame rate?** The example puts this down to frames being generated more slowly than the frame rate demands. It offers two remedies: optimize frame generation, or reduce the resolution.

**Do the colors look wrong?** Two causes are named, a mismatch between RGB and BGR byte order or a wrong YUV conversion, and the fix is to verify the color space conversion formula. Byte order matters in the example's own helper, `RGBToYUV420`, which expects 3 bytes per pixel in BGR order:

```cpp
int rgbIndex = (y * width + x) * 3;
int R = rgb[rgbIndex + 2];  // BGR order
int G = rgb[rgbIndex + 1];
int B = rgb[rgbIndex + 0];
```

Blue is taken from offset 0, green from offset 1 and red from offset 2. A buffer that stores red first would have its red and blue values exchanged by these lines.